To receive a reconciliation workbook already organized the way the team classifies differences, name the categories in the request. A single mention does it: a phrase like "timing, rounding, true breaks" is the user's own classification, and the intercompany workbook returns sorted into those buckets. The practice of giving your own categories is one of the prompt techniques for reconciliation in Claude Cowork.